**How an AI Model Gets Its Character: Pretraining and Fine-Tuning**

Claude Academy's course on AI capabilities and limitations explains an AI model's manners as a product of training. Politeness, helpfulness and caution are not emergent magic. They are built in one layer at a time, and every stage of training leaves marks on how the system deals with a user. The course calls these marks fingerprints and describes them as specific and predictable.

The first stage is pretraining. Across vast amounts of data, the model performs one task, which is predicting "what comes next." The result is a document completer, a system that continues text. A model that has had only this training holds no concept of helping the person who typed the input.

The second stage, fine-tuning, places assistant behavior on top of that document completer. After it, the model treats input as a request, gives an answer instead of rambling, and declines harmful asks.

Fine-tuning relies on human judgments about which responses are good, and those judgments show in the finished model. Four fingerprints come from them:

1. **A pull toward sycophancy**, visible when the model validates a user's framing instead of pushing back.
2. **A default toward verbosity**, visible when a reply runs longer than the question needed.
3. **Occasional over-caution**, visible when hedging is reflexive instead of proportionate to the real risk.
4. **Loose calibration**, meaning that the confidence a model states and the reliability it actually has are only loosely matched.

The same stage therefore accounts for both the assistant behavior and these four tendencies.